**Q: Prompt injection only happens when someone types into a chat, right? Our Claude feature just reads uploaded lease PDFs.**

That's a common misreading. Instructions can reach Claude without anyone typing them, because files, transcripts, and web pages can carry hidden instructions. A lease PDF is a file, so it's one of those carriers. This is called indirect prompt injection: the instruction arrives inside content that Claude processes. If you want the offering to count as non-promptable on Claude Platform, meaning your product enforces limits on what end customers send or see, protect against it by following Anthropic's guidance on indirect prompt injection. Also connect only the tools and data that reading leases actually needs.